Fatima compares invoices from her old and rewritten systems. Every pair differs in its print time and generated reference number, and one pair also shows a changed label that she may be willing to live with.

The code-modernization plugin's `modernize-transform` command treats these two cases separately when legacy and new outputs are compared. A mask hides a field from the comparison, and Claude is told to mask only fields that legitimately vary, such as timestamps and generated ids, and to say what each mask hides. The print time and reference number qualify. The changed label is a real difference. If it is accepted, it is recorded with a reason in the case's `approvedDifference` in `cases.json`, the file that lists the output pairs. Only a person accepts such a difference, so that decision is Fatima's and not Claude's.